Nothing on the API side sits idle while a ten-minute build finishes for an agent built on the Claude Messages API. The application holds the conversation itself by postponing its reply to one particular tool call, with no request in progress, and resumes once the build output exists. The call it postpones is Claude's call to the `wait` tool, which belongs to the async tools feature: slow calls are first marked `status: "running"` and get their real result afterwards.